Step 2 (Ground in standards) of Anthropic's `k12-lesson-plan-creation` skill covers the case where the Learning Commons Knowledge Graph, a connector that gives Claude access to academic standards, is connected. Claude is told to follow the subject's part of `references/learning-commons-kg.md` and to make the calls before drafting. The skill labels not calling a connected graph a critical failure. From each call Claude is to extract only what that call specifies, then proceed directly to Step 3 (Build the lesson) without summarizing its findings in chat.